**Q: Reviewing a pull request for our EFS bucket config on Google Cloud. What should it look like for the EU region?**

For Enterprise Frontier Safeguards (EFS, beta) on Claude models on Google Cloud (Google managed), `main.tf` sits next to the `module` folder:

```hcl
module "anthropic_cms" {
  source           = "./module/cms-setup"
  project_id       = "BUCKET_PROJECT_ID"
  anthropic_org_id = "YOUR_ANTHROPIC_ORGANIZATION_ID"
  contents         = "records_transcripts_cases"

  buckets = {
    eu = {
      name           = "YOUR_BUCKET_EU"
      location       = "europe-west4"
      endpoint_group = "eu"
    }
  }
}

output "anthropic_enrollment" { value = module.anthropic_cms.enrollment }
```

Confirm that `project_id` is the bucket project and that `anthropic_org_id` matches platform.claude.com/settings/organization. Make sure the `contents` line stays, since you need it to review possible misuse. With it, the bucket holds records (encrypted copies of prompts and responses), Safety Cases, and readable text copies of flagged prompts and responses.